Copying the first host's files is how one more host joins a running Docker Compose install of a Claude Enterprise MCP tunnel. That procedure, "Add a host," skips forward proxy setup, as does an install where the setup is already complete. In any other case, a network with a forward proxy gets it set up before the install begins. Check the release as well: if your forward proxy images were built on one release and you verify another, rebuild them on the release you verified.